For a language school's practice sessions on Zoom, Sofia wants her bot to receive the meeting's combined sound so she can feed it to a transcriber. She has found the subscribe call but can't tell what its second argument does.

Step 4 of the Meeting SDK Bot (Linux) guide, in the partner-built Zoom plugin (anthropics/knowledge-work-plugins), answers that `true` selects mixed audio. The call chains from the meeting service to the audio controller and then to the audio helper. The first argument is a delegate, an `IZoomSDKAudioRawDataDelegate` through which PCM audio data arrives:

```cpp
IZoomSDKAudioRawDataDelegate* audioDelegate = new MyAudioDelegate();
SDKError audioErr = meetingService->GetMeetingAudioController()
    ->GetMeetingAudioHelper()
    ->subscribe(audioDelegate, true);  // true = mixed audio
```

In the guide's flow this comes after `StartRawRecording()` has succeeded, because that call enables the raw data flow. The sample logs "[AUDIO] Subscribed to mixed audio" when `audioErr` equals `SDKERR_SUCCESS`.